`GET https://api.anthropic.com/v1/organizations/analytics/artifacts` is the Get Artifact Activity endpoint of the Claude API. It reports an organization's artifact-creation activity for one day, broken out by MIME type. The day goes in the `date` query parameter as a UTC date written YYYY-MM-DD, such as `date=2026-09-01`. Dates earlier than 2026-01-01 are not supported. Data is typically available with a 1-day lag, which varies by query, and figures may be revised by a few percent over the following days. Calls need an API key with the `read:analytics` scope.